Claude's current tokenizer fits fewer words into each token than the one it replaced. It was introduced with Claude Opus 4.7, and on it 1M tokens hold roughly 555k words. Models before it fit about 750k words into the same 1M tokens, a gap of around 195k words. For a 200k-token context, the rough equivalent is 150k words. All of these word counts are estimates.